The manager of a car-parts sourcing agent hears that its responses are about to get much slimmer and asks the developer whether the token forecast should drop too. The planned change to Claude's web search tool in the Messages API is this:

```json
{"type": "web_search_20260318", "name": "web_search", "response_inclusion": "excluded"}
```

The forecast should stay where it is. `response_inclusion`, which requires `web_search_20260318` or later, set to `"excluded"` drops the nested search call and result blocks that a completed code execution call in the same response consumed. Claude reads the output of that code and not those nested blocks, so removing them leaves token usage untouched. The gain is a response without raw search content the agent doesn't need.

What reduces token use on search-heavy requests is dynamic filtering, where code filters results before they reach the context window. It is the default on this tool version.